Claude Platform on AWS and Claude Models on Google Cloud (Anthropic managed) change how a request reaches the Activity Feed, the organization activity record in Anthropic's Compliance API. On these two platforms, the client sends the request to the platform's own base URL and authenticates with the platform's credentials. Those credentials take the place of a key such as a Compliance Access Key or an Admin API key.